Can a model ID copied from Claude API code be reused on Google Cloud? For Claude Haiku 4.5, the answer depends on who manages the offering. The dated Claude API ID, `claude-haiku-4-5-20251001`, carries over unchanged to Claude Models on Google Cloud (Anthropic managed). Claude Models on Google Cloud (Google managed) has its own spelling, with an @ placed before the date: `claude-haiku-4-5@20251001`.